The `product` filter on `GET /v1/organizations/analytics/connectors`, the Claude API's Get Connector Usage endpoint for Claude Enterprise organizations (scope `read:analytics`), restricts results by product surface. Its value is one of `chat_cowork_unified`, `chat`, `claude_code`, `cowork` or `office_agent`. The value `chat_cowork_unified` is accepted only where Chat and Cowork unified is available.

```
GET /v1/organizations/analytics/connectors?date=2026-06-10&filter[]=product:cowork
```